**Half our staff don't have Git installed. Does that rule out plugins from our company's Git marketplace in Claude Desktop?**

In most setups it doesn't. Claude Desktop v20.12914.0 (2026-12-31) let plugins from an organization's Git marketplaces install on computers without Git in third-party (3P) deployments. The exception is a marketplace whose `credentialKind` is `userGit`, so check that value on yours.

Watch out for Git LFS. In that version, files kept in Git LFS arrived only as placeholders on the computers without Git. A later Claude Desktop release made them placeholders on every computer. If a plugin needs such a file, commit the file without Git LFS and update any pinned commit.